While repairing a broken collector at a university research lab, Amara wants to try a send from the Claude API after each fix. The export is currently switched off, and she worries that trial sends might alter its settings or its recorded delivery history.

She can use the Claude API's test call for telemetry destinations, the OpenTelemetry destinations registered for an organization:

```
POST /v1/organizations/telemetry_destinations/{destination_id}/test
```

A test leaves the destination's configuration, `state` and `delivery_health` (its most recent recorded delivery results) unchanged. A disabled destination can be tested too, so Amara does not have to enable it first, and a successful test will not enable it for her.

Pacing is the constraint. She should wait 10 seconds between tests of one destination, because a request that comes sooner may be answered with status 429.